**How do I control what a Claude Code session is called so my other sessions can message it? And what if I never name it?**

You have two ways to set the name: the `/rename` command and the `--name` flag. In cross-session messaging, where Claude passes text from one of your sessions to another, a session answers to the name you gave it by either route. For example:

```text
/rename api-worker
```

Naming is optional. If you skip it, Claude Code picks a name for the session itself. For an interactive session, that automatic name is the one displayed in listings of running sessions.